**How long the Claude Cookbook RAG evaluations took**

The Claude Cookbook guide "Retrieval augmented generation" (July 2, 2024) recorded very different run times for its two evaluations. Retrieval evaluation, which checks only whether the right document chunks were fetched, covered 100 questions in about 6 seconds. End-to-end evaluation, which generates an answer and then has Claude judge it, needed about 5 seconds per question, an estimated 8 minutes or so for the full 100. That run used Claude 3 Haiku to generate and Claude 3.5 Sonnet to judge. The guide suggests skipping the full end-to-end evaluation when conserving tokens.